**Where a beta response says why it ended**

Code that branches on why a beta Claude Messages API response ended has ten cases to consider: `end_turn`, `tool_use`, `stop_sequence`, `max_tokens`, `model_context_window_exceeded`, `pause_turn`, `server_timeout`, `compaction`, `refusal` and `schema_enforcement_failed`. A streaming client will additionally see null in the `message_start` event, and nowhere else does the value come back null. All of these are read from the message's `stop_reason` field, whose type is `BetaStopReason`.